**Q: My system prompt template refreshes the date and git branch on every call. How should I handle that with preserved thinking?**

On Claude API models with preserved thinking, such as Claude Sonnet 5.6, that refresh can invalidate later thinking. Build `system` and the first message a single time and resend both unchanged. When a value changes, give it a separate text block in the user message you're about to send, placed after any tool results:

```json
{
  "role": "user",
  "content": [
    { "type": "text", "text": "Environment update: the current branch is now release-2." },
    { "type": "text", "text": "Run the tests again." }
  ]
}
```

Mention the value only on the turn when it changes, and keep that block in the history afterward. Dates, files, and other context all follow this pattern.